**Q: I just installed Anthropic's Small Business plugin. I figured spotting customers who are about to leave mostly means reading reviews and complaints for a bad mood. Is that how it works?**

Not according to the plugin's own guidance. The review-reputation skill, in the GitHub repository anthropics/knowledge-work-plugins, has a reference file called churn-signals.md that covers quiet customers and win-backs. It opens from the premise that most customers never complain before leaving: "They just stop." A customer who stops ordering without a word leaves no complaint behind to read, so the file calls finding these people "a data job, not a sentiment job." In practice the skill has Claude look at order and job history, such as how long it has been since each customer last bought.